**Troubleshooting: List Plugins (`GET /v1/organizations/plugins`) fails**

This entry covers the Claude API endpoint that lists an organization's Plugins.

**First check: is the organization eligible?** The Plugins API serves Claude Enterprise organizations only. No choice of key or header makes it available to a Claude Platform (Claude Console) organization or to an organization with HIPAA readiness enabled.

**A 400 after adding `organization_id`.** The value is in the wrong form. The `organization_id` query parameter must be the organization's UUID or its ID with the `org_` prefix, and anything else returns a 400.

**A 404 after adding `organization_id`.** There are three causes to rule out:

- The key cannot read other organizations. Only a `read:org_audit` or `read:compliance_org_data` key that was created for all of a parent organization's linked organizations can select a child organization. Every other key may pass just its own organization's ID and gets a 404 for any other.
- The organization named is not a child of the key's parent.
- The Plugins API is not available in the organization named.

**The request has no `organization_id`.** A key with no organization of its own must pass the parameter on every request.

**The request has no version header.** `anthropic-beta: ce-plugins-2026-09-01` is optional, but when it is absent, `anthropic-version` has to be sent.

**A job reaches the rate limit sooner than expected.** The limit is 300 requests per minute, and List Plugins does not have it to itself: all Plugins API `GET` and validation requests draw on it. It applies to the organization the key was created in, or to the parent organization when the key has no organization of its own.